**Gateway route matching for Claude Code: exact URL or path?**

My gateway has a rule that compares the whole URL with `/v1/messages`, and Claude Code's inference calls don't hit it. What am I missing?

Claude Code adds a query string. Inference requests post to `/v1/messages?beta=true`, so a full-URL comparison against `/v1/messages` won't match. Configure your LLM gateway to match on the path instead.

For the Google Cloud's Agent Platform format (formerly Vertex AI), a method such as `:streamRawPredict` is a suffix on the end of the publisher model path:

```
/projects/{project}/locations/{location}/publishers/anthropic/models/{model}:streamRawPredict
```

Write the Agent Platform rules so that they recognize the method suffix attached to that longer path.